The lock file of a C# strategy game's dialogue editor shows Claude packages with very different version numbers: one at 13.0.0 and two at 1.0.0. The developer filling in the game's credits assumes the low-numbered ones are old and still carry the previous terms.

Those numbers all mark the same switch. In the Claude API C# SDK, the main `Anthropic` package comes under the Apache License, Version 2.0, at 13.0.0, its first version to use API version `2026-10-21`. The other packages have separate numbering and change license in their own 1.0.0 releases: `Anthropic.Bedrock`, `Anthropic.Vertex`, `Anthropic.Foundry`, `Anthropic.Aws`, `Anthropic.GoogleCloud` and `Anthropic.Mcp`.

So `Anthropic` 13.0.0 with `Anthropic.Vertex` 1.0.0 and `Anthropic.Mcp` 1.0.0 means three Apache 2.0 entries in the credits. Versions below those numbers remain under the MIT License. The license change itself calls for no code edits.